**Starting a TypeScript agent session with two plugins**

To give an agent the features of two Claude Code plugins, one at a relative path and one at an absolute path, a TypeScript program describes each folder as an object with `type: "local"` and a `path`. It then iterates over the session's messages with `for await (const message of ...)`. In the TypeScript Claude Agent SDK, those objects belong in the `plugins` field of the `options` passed to `query()`.

```typescript
import { query } from "@anthropic-ai/claude-agent-sdk";

for await (const message of query({
  prompt: "Hello",
  options: {
    plugins: [
      { type: "local", path: "./my-plugin" },
      { type: "local", path: "/absolute/path/to/another-plugin" }
    ]
  }
})) {
  // Handle each message
}
```